Marcus built a desktop tool with a cancel button that interrupts his agent. A tester pressed it while a slow safety check was still deciding whether to allow a file write, and the file was written anyway.

The safety check is a `PreToolUse` hook callback in the Claude Agent SDK, which runs before a tool call. The outcome depends on the Claude Code version. Before v2.1.208, a tool call could still proceed if the query was interrupted during a pending `PreToolUse` callback, which fits what the tester saw.

On v2.1.208 and later, interrupting the query while a callback is pending makes Claude Code cancel the pending tool call. Marcus confirms that the tester's build used an earlier version and moves to v2.1.208 or later, so pressing cancel during the check stops the write.